At month end, a reviewer wants proof that a new set of accounting rules actually catches every transaction. The TRES Finance plugin's tres-erp-rule-suggestions skill points to one check: it treats the Tres Finance presync report as the ground truth for validation.

The skill tells Claude to export the presync report twice. The first export comes before designing rules, to understand the current state. The second comes after applying rules, to validate coverage.

Three signals in the report matter most: `no_account_matched` errors, the `COA Mapping Rule` distribution, and clearing account net balances. COA stands for chart of accounts. Clearing accounts come from rules for tags such as SWAP or BRIDGE, which assign `income_account` and `expense_account` to the same account. The coverage the skill aims for is that every transaction hits at least one inventory rule, an income or expense rule, a fee rule and a gain/loss rule.